A food truck's ordering chatbot lists the day's menu in its instructions to Claude. When the tacos sell out mid-conversation, the developer tries sending the updated instructions with the customer's next message and gets a 400.

That chatbot uses a message thread, the beta Messages API feature (header `message-threads-2026-08-12`) that stores a conversation briefly on the server. A thread reads `system` and `tools`, plus any `cache_control` placed on them, from the create request alone. Sending either field on a continue request is an error, even as `null`.

To apply the new menu, start another thread: send the full conversation, the new `system` and the `tools`, with `"thread": {"type": "create"}`, then continue from that response's `id`. On some models, Claude Sonnet 5.6 among them, the change invalidates existing `thinking` and `redacted_thinking` blocks; omit them all to avoid a possible 400.